# The autoscaling orchestrator in Claude Code self-hosted environments

A Claude Code self-hosted environment (public beta on Team and Enterprise plans) can run an optional second process beside its runners. The `self-hosted-runner orchestrator` subcommand spawns on-demand runners as sessions queue, and it does so through a `spawn-runner` hook that you supply.

Five flags carry over from the runner: `--api-url`, `--environment-secret-file`, `--hooks-dir`, `--health-port`, and `--log-level`. Their defaults match the runner's, as do their environment variables where the runner's flag has one. The exception is `--hooks-dir`, which the orchestrator requires and which has to contain the `spawn-runner` hook.

The central timing value is `--expected-spawn-seconds`, 120 by default. It states the expected p99 time between the orchestrator receiving a spawn request and the new runner registering, with any wait for capacity on your platform counted in. The orchestrator sends it on every poll as the server-side lease. When the lease runs out with no runner registered, the session is offered again under a fresh order ID. The server accepts 10 to 3600, and every replica must use the same number.

Two flags bound the hooks. `--hook-concurrency` (default 4) limits how many run in parallel and how many spawn requests one poll claims. `--hook-timeout` (default 60 seconds) terminates a hook's process tree. That timeout plus a 5-second kill grace must remain below `--expected-spawn-seconds`, and the orchestrator checks this at startup. The defaults satisfy the rule, since 65 is less than 120.

Pre-warming is off at the default `--min-idle 0`. A higher number keeps at least that many idle session slots free by spawning standby runners ahead of demand. Setting `--exit-if-unused-min` on the runners lets surplus standby runners reclaim themselves.